By default, listing Workload Identity Federation (WIF) service accounts, issuers or rules through the Claude Admin API uses a page size of 20. Any size between 1 and 100 can be chosen with `limit`. To continue past the first page, copy the cursor from the response's `next_page` field into the `page` query parameter of the following request. For federation rules, the items arrive in `data`, in the shape `{"data": [...], "next_page": "..."}`.